The rivet-sdk skill in the Zoom plugin for Claude (repository anthropics/knowledge-work-plugins) describes a Rivet upgrade as three checks carried out in parallel:

1. Release changes in the `@zoom/rivet` package.
2. Changes in the underlying Zoom API and event payloads.
3. Changes to the Marketplace app's config and scopes.

Under this approach, a new package version is only one of the things to examine, since the Zoom API and the Marketplace app settings get checks of their own.